Noor, a freelance developer, inherits a half-finished webinar page from another contractor. Every join attempt is rejected as badly signed, and she has no idea whether the credentials, the code or the server is at fault. She needs an orderly way to find out.

For Zoom Meeting SDK Web error 3712 (SIGNATURE_INVALID), the error reference in the Zoom plugin, part of Anthropic's knowledge-work-plugins repository, lists four debug steps:

1. Verify the SDK Key and Secret in the Marketplace.
2. Check the signature generation code.
3. Ensure the server time is accurate through NTP sync.
4. Test with Zoom's official auth-endpoint-sample, at github.com/zoom/meetingsdk-auth-endpoint-sample.

The steps follow the error's listed causes, which include a Secret that doesn't match the Key, an algorithm other than HS256, a missing or incorrect `appKey` field, and clock skew between the server and Zoom.